Anthropic's Founder's Playbook, a guide to building an AI-native startup, states that "agentic coding tools generate code that works, not code that is inherently secure." It explains the gap by how each kind of fault shows up. Functional code is easy to judge, since a feature either works or it doesn't. Security vulnerabilities are invisible until they are exploited, so no natural feedback loop alerts a first-time founder that something is wrong.